**Getting a local file into a connected tool**

To put a local report on a ticket from Claude Code, tell Claude what to do and give the file's path, for example "Attach ./reports/q3-summary.pdf to the ticket I opened today", and accept the permission prompt should one come up. This works when the claude.ai connector supports receiving files, the file is no larger than 499 MiB, and Claude Code is v2.1.333 or newer, among other requirements. The capability is called file transfers and is in beta.